**Q: I've seen a `RecordingManager` class mentioned for Zoom's web Video SDK. How does it set itself up and notify my UI?**

`RecordingManager` is an example class in the cloud recording guide of the Zoom plugin, in Anthropic's knowledge-work-plugins repository, written for the Zoom Video SDK for Web. Its `init()` method gets the recording client, reads the initial status and registers event listeners:

```javascript
init() {
  this.recordingClient = this.client.getRecordingClient();
  this.currentStatus = this.recordingClient.getCloudRecordingStatus();
  this.setupEventListeners();
}
```

Two callbacks notify your UI. On a `recording-change` event, the class updates `currentStatus` and calls `onStatusChange` with the new state, if that callback is set. When `individual-recording-change` arrives with the state 'Ask', the host's request for consent to individual recording, it calls `onConsentRequired`, if set.